`addResource(...)` on the `SessionCreateParams` builder attaches a resource to a Managed Agents session at the moment the Anthropic Java SDK creates it. Given a `BetaManagedAgentsFileResourceParams` holding the ID of an already uploaded file and a mount path, it mounts that file in the new session. The agent and the environment exist beforehand and are referenced by ID, and the call goes through the beta client.

```java
var session = client.beta().sessions().create(SessionCreateParams.builder()
    .agent(agent.id())
    .environmentId(environment.id())
    .asyncTools(BetaManagedAgentsSessionAsyncToolsEnabledParams.builder().build())
    .addResource(BetaManagedAgentsFileResourceParams.builder()
        .fileId(file.id())
        .mountPath("/data.csv")
        .build())
    .build());
```